**One pod from before the rollout restart is still terminating. Does that matter for testing our Helm MCP tunnel on the new CA?**

Yes, wait for it. When a Claude Enterprise MCP tunnel on Helm switches to a certificate authority (CA) that setup added, a matching fingerprint is not the only condition for the tool call test. After an Owner confirms that the install's CA fingerprint matches the CA that setup added, hold off until no old pod is left, and then test the tunnel with a tool call. A passing test is what allows the old CA to be revoked. Argo CD and `kubectl apply` installs follow the Helm instructions wherever the tool has none of its own.